An engineering manager at a robotics company wants one internal portal for team spending, throughput caps per workspace, and coding-assistant productivity. Her developer expects to request a separate permission for each panel.

In a Claude Console organization, a single Console Admin API key covers them. The key manages the organization it was created in and has no scopes to choose. A program holding it can call:

- **Admin API:** members, invites, workspaces and Developer API keys (the keys that call Claude)
- **Usage and Cost Analytics API:** token usage and cost
- **Usage and Cost API (legacy):** usage and cost
- **Rate Limits API:** read organization rate limits, set workspace limits
- **Claude Code Analytics API:** Claude Code productivity
- **Compliance API Activity Feed:** organization-wide activity events, if the Compliance API was enabled before key creation

By default, sensitive actions such as inviting members need an `org:admin` token.